**Q: I'm getting `subagent_type is required` from an Agent tool call in Claude Code. I thought that field could be left out. What's going on?**

Leaving it out depends on having a fallback. The Agent tool is what Claude uses to start subagents, and a call that omits `subagent_type` fails with `subagent_type is required` when the session has no `general-purpose` subagent to fall back on.

Check whether your session still has `general-purpose`, the built-in subagent for complex, multi-step tasks. For example, setting `CLAUDE_AGENT_SDK_DISABLE_BUILTIN_AGENTS=1` in non-interactive mode or the Agent SDK removes all built-in types, including that one. In a session without it, Agent tool calls need to include `subagent_type`.